Reporting on a serious adverse event does not end with one submission: follow-ups are sent whenever new information arrives, and a final report closes the case at resolution or stabilization. The document behind this identifies the participant by study ID, initials, age and sex, then gives the event term, dates, outcome, which seriousness criterion applied, severity as a CTCAE grade, attribution, whether the event was expected, what was done with the intervention, concomitant medications and procedures, and the investigator's narrative of the clinical course. Anthropic's clinical-trial-protocol skill calls it the SAE report form.